**cURL header flags for the Claude Tag API**

`x-api-key`, `anthropic-version` and `anthropic-beta` form the fixed header set for cURL calls to the Claude Tag API, a beta for Claude Enterprise organizations. The first carries the Enterprise Admin API key, which Anthropic's samples read from the `ANTHROPIC_API_KEY` environment variable.

```
-H "x-api-key: $ANTHROPIC_API_KEY" \
-H "anthropic-version: 2026-10-21" \
-H "anthropic-beta: experimental-claude-tag-2026-10-21"
```

A fourth header, `content-type: application/json`, is conditional and joins the others only when the request has a JSON body.